**Q: I manage an engineering team and we live in our ticket tracker. CodeRabbit connects to tools like Jira and Linear, doesn't it? And is there anything for managers?**

It does, and there is. CodeRabbit, a code review platform that uses Claude, offers ticketing integrations with tools such as Jira and Linear, which Anthropic's case study on the company says enhance workflow efficiency. For engineering leadership, the platform provides analytics dashboards and customizable reports to support data-driven decisions. Developers on the team also get one-click fixes, which the case study credits with enabling rapid decision-making and faster bug resolution. Jira and Linear are named in the case study as examples of the ticketing tools supported.